An insurance broker's IT team wants one archive of everything staff discussed with Claude in the browser side panel. Their first version queries a single endpoint and misses conversations that employees remember having.

Claude in Chrome, the browser extension behind that panel, produces three kinds of conversation, and the Compliance API (for Claude Enterprise organizations) returns each from a different place:

| Kind | How it ran | Where to fetch it |
| --- | --- | --- |
| Local session | On the user's machine, in the classic side panel or from a scheduled shortcut | Local session endpoints, `product_surface` `claude_in_chrome` |
| Remote session | In the side panel, as a Cowork session in the cloud | Remote session endpoints, `product_surface` `cowork_remote` |
| Chat | In the side panel, as a chat in the unified Claude experience | Chat endpoints |

One organization can have more than one kind, so the archive should export all three.